Centrally managed plugins, meaning Claude Code plugins that your organization manages for its users, are available in local sessions in the Claude Desktop Code tab the same way they are in the Claude Code CLI. One exception applies: the desktop app withholds some plugins under the `disableSideloadFlags` setting, and those aren't available in its local sessions.